`OutputConfig` in `anthropic.BetaMessageNewParams` is where the Claude Go SDK takes a struct as the schema for structured outputs (JSON replies that follow a schema). Set its `Format` to a `BetaJSONOutputFormatParam` whose `Schema` points at a variable of a struct type with `json` tags. The SDK generates and transforms the JSON schema from the struct, then unmarshals the response into that variable. Struct-as-schema is in beta.

```go
type Ticket struct {
	Summary string `json:"summary"`
	Urgent  bool   `json:"urgent"`
}

var ticket Ticket
_, err := client.Beta.Messages.New(context.Background(), anthropic.BetaMessageNewParams{
	Model:     anthropic.ModelClaudeOpus5_6,
	MaxTokens: 1024,
	Messages: []anthropic.BetaMessageParam{
		anthropic.NewBetaUserMessage(anthropic.NewBetaTextBlock("Summarize: checkout is down.")),
	},
	OutputConfig: anthropic.BetaOutputConfigParam{
		Format: anthropic.BetaJSONOutputFormatParam{Schema: &ticket},
	},
})
```